**The local MCP servers dialog in an import**

Local MCP (Model Context Protocol) servers get a second dialog in each import of a confirmed export file into Claude Desktop on third-party (3P). The dialog lists up to five servers with their full commands and environment variables. Claude Desktop tries right away to start the servers that the user adds. Tool permissions aren't imported, so blocks that the user set on tools on the old device don't apply on the new one.